**Q: Can I get a list of our plugin marketplaces into Terraform, or do I have to call the API myself?**

Terraform can read them for you. The Anthropic Terraform provider has a data source called `anthropic_beta_plugin_marketplaces`, which lists plugin marketplaces and returns them in a read-only attribute named `items`, a list of objects with one entry per marketplace.

```hcl
data "anthropic_beta_plugin_marketplaces" "all" {}
```

Install the provider with `source = "anthropics/anthropic"`, which is its only official source address. A provider runs with access to your Anthropic credentials, and one installed from any other address could read them. The provider is in public beta, so breaking changes may require updates to your configuration.